Not every feature added to Claude Managed Agents in April and May 2026 shared one beta header. The endpoints of the Dreams research preview, released May 6, 2026, sat behind a header of their own, `dreaming-2026-04-21`. Multiagent orchestration and Outcomes, both in beta from that same date, and agent memory, in beta from April 23, 2026, fell under the product's standard header, `managed-agents-2026-04-01`.